No command-line flag and no file can deliver your Compliance Access Key to Anthropic's verifier for the beta Access Transparency transparency log. The key has to sit in the job's environment under the name `ANTHROPIC_COMPLIANCE_ACCESS_KEY`. With that set, have the job fire no less often than once a day (every hour is reasonable) and invoke `axt-verify` with your organization UUID, a state file path and the `run` command:

```bash
export ANTHROPIC_COMPLIANCE_ACCESS_KEY="<your Compliance Access Key>"
axt-verify --org <org UUID> --state <path>.state run
```